**Need Claude Tag to call Amplitude's User Profile API. Does the built-in Amplitude connector handle that?**

The **Amplitude** entry in Claude Tag's connector list doesn't cover it. The User Profile API is served from its own host, `profile-api.amplitude.com`, and it authenticates with a different header, so an admin connects it as a custom service instead. The same approach applies to other Amplitude APIs that the **Amplitude** entry doesn't cover. Keep the regular entry for its two routes: analytics queries through the Dashboard REST API with an API key and secret key, or work on charts, dashboards, cohorts, and experiments through Amplitude's MCP tools after signing in.